**When the identity provider's signing certificate changes**

A SAML identity provider's certificate rotation calls for a manual step in Claude for Government, which reads provider metadata only from pasted text and never retrieves it from a URL. The tenant administrator therefore gets a fresh copy of the metadata XML from the provider once the signing certificate has rotated. That new document goes into the **IdP metadata XML** field on the Identity and access page, and the change is submitted with the **Update** button.